Priya maintains a dozen small services and is about to set up a third stream of coordinated work for Claude. She has blocked out time to redo all the GitHub wiring from scratch, as she assumes each new setup requires.

She can skip most of it. In Claude Code's Projects (public beta on Pro, Max, Ultra, Team, and Enterprise plans), where one conversation with Claude runs related tasks as parallel threads, GitHub setup mostly happens once rather than per project. Priya connects her GitHub account to Claude a single time. The Claude GitHub App is installed once per repository, or once for an entire GitHub organization if she gives it all repositories.

Two cases send her back to the setup steps: adding a repository that the Claude GitHub App doesn't cover yet, and adding one from a GitHub organization that enforces SSO.